`git worktree add`, `git worktree move` and `git worktree remove` were changed to fail read-only in Claude Code's sandbox on macOS and Linux, as of version 2.1.323 (November 12, 2026). Commits were restricted in the same release: a commit fails read-only in any worktree that the session wasn't started in or given. That restriction holds even when the worktree sits inside the project.